**Tidying a config. With `*.example.com` already in the host list, I can delete the plain `example.com` line as a duplicate, yes?**

Keep both lines, because they match different hosts. In a Claude Managed Agents cloud environment (beta) with `limited` networking, `allowed_hosts` lists the hosts that the sandbox may reach. The wildcard `*.example.com` matches every subdomain of `example.com` and leaves out `example.com` itself. The bare entry `example.com` matches that one exact host, so it doesn't even cover `www.example.com`. Deleting the bare line would cut the agent off from the root domain, and deleting the wildcard would cut off the subdomains. In the Python SDK:

```python
environment = client.beta.environments.create(
    name="company-sites",
    config={
        "type": "cloud",
        "networking": {
            "type": "limited",
            "allowed_hosts": ["example.com", "*.example.com"],
        },
    },
)
```